# How to route incoming POSTs at an MCP Events webhook endpoint

A webhook endpoint for the MCP Events extension (SEP-3415, created 2026-10-05, Final) sits between the MCP server and the client that consumes events. It receives ordinary events (`EventOccurrence` bodies) and also control envelopes, and it must treat them differently.

1. **Verify the signature** before processing anything.
2. **Look for a top-level `type`.** When it is absent, the body is an `EventOccurrence` with `eventId` and `data`. When it is present, the body is a control envelope of type `gap`, `terminated` or `verification`, and `type` replaces those two fields.
3. **Forward `gap` and `terminated`.** The endpoint MUST pass both to the consuming client over whichever channel already carries events.
4. **Answer `verification` locally.** This envelope never goes to the client. The endpoint replies in the HTTP response, and the client finds out how it went from the result of its `events/subscribe` call.

```text
verify signature
if body has no top-level "type":       forward as event
else if type is "gap" or "terminated": forward on the event channel
else if type is "verification":        respond 2xx, echoing challenge
```

The verification exchange happens before the server turns on delivery for a `(principal, url)` pair it has not verified, where the principal is the authorized MCP identity and `url` is the callback URL. The server sends a signed request body:

```json
{"type":"verification","challenge":"<nonce>"}
```

The endpoint responds with a `2xx` status and this body:

```json
{"challenge":"<nonce>"}
```

The nonce is valid once and only briefly. The server compares the echoed value in constant time and activates delivery only when the two are equal.